Importing a Claude Tag channel or workspace into Terraform before the first apply lets you see and keep its stored settings. Without that step, a workspace resource's first apply always clears the settings you omit (`enabled`, `instructions`, `model`, `environment_id`, `guest_policy`), and a channel resource's first apply clears them if the channel is already set up. The plan warns about the clearing but doesn't list the stored values. These rules apply to the Anthropic provider with the Claude Tag API, in beta for Claude Enterprise organizations only.